**Review of a forward proxy change request for an MCP tunnel**

A network team proposed these settings for a TLS-intercepting forward proxy in front of a Claude Enterprise MCP tunnel stack. The plan inspects all connections, including those of the tunnel client (`tunnel-client`) to `elm.relay.anthropic.com` and `maple.relay.anthropic.com`.

1. Close any connection after one hour.
2. Cap WebSocket binary messages at 64 KiB.
3. Buffer messages briefly and forward them in batches.
4. Strip unrecognized request headers.
5. Log all request headers.

**Item 1: reject.** The tunnel client's connections should have no time or size limit. All calls share the WebSocket connection, and closing a connection ends the calls on it.

**Item 2: raise.** Binary messages of up to 128 KiB must be allowed.

**Item 3: reject.** Each binary message, ping, and pong must be forwarded with no added delay.

**Item 4: add exceptions.** On the two relay hostnames, `Authorization` and the `X-Relay-*` headers must arrive unchanged. In requests from the setup component (`setup`) to `api.anthropic.com`, the same holds for `anthropic-beta`.

**Item 5: change.** Keep the `Authorization` header out of the logs.

**Missing.** The request should state that the WebSocket upgrade over HTTP/1.1 is allowed for both relay hostnames.

**For the approver.** Under full inspection, the forward proxy is able to read the connect token and the setup token and to send its own requests to your MCP servers. The alternative is to exempt the tunnel client from interception.